**I expected `batch_moderate_messages` to hand back a tuple of flag, categories and explanation, like the single-message Claude moderation helper. What does it return?**

It returns the whole parsed assessment object. In Anthropic's Python example for the Claude API, `batch_moderate_messages(messages, unsafe_categories)` sends one request and ends with these lines, where `response` comes from `client.messages.create`:

```python
text_block = next(block for block in response.content if block.type == "text")
assessment = json.loads(text_block.text)
return assessment
```

The `next(...)` expression picks the first content block whose `type` is `"text"`. `json.loads` parses `text_block.text`, and the function returns the result without unpacking it. The caller then reads the flagged messages from its `"violations"` key.